**The `name` field of an MCP tool**

In a Model Context Protocol (MCP) tool definition, `name` is the tool's unique identifier within the server's namespace. It also acts as the primary key for tool execution, meaning it is the value by which a client tells the server which tool to run. Under protocol version 2026-07-28, names should follow a clear naming pattern. A calculator tool, for instance, is better called `calculator_arithmetic` than just `calculate`. The field appears in each object of the `tools` array returned by `tools/list`.